A developer pastes a Claude API streaming example into an older PHP project, and the call throws `Unknown named parameter $model`. The installed Anthropic PHP SDK is the cause: at v0.4.0 or earlier it expects a single `$params` array, so an argument written as `model: ...` is rejected. Running `composer require "anthropic-ai/sdk"` upgrades the package. The named-parameter form of `createStream`, shown here, needs v0.5.0 or newer.

```php
$stream = $client->messages->createStream(
    model: 'claude-opus-5-6',
    maxTokens: 64000,
    messages: [['role' => 'user', 'content' => 'Write a haiku']],
);
```